"Verified by a panel of agents" is the trust label that the Claude Security plugin for Claude Code puts on a suggested patch. The panel has two members: the independent verifier, and a fresh reviewer who challenges the diff, looking for an attack path it opens or a route it leaves open to the finding's exploit. According to the plugin's patch products specification, the trust label a user reads is always this panel verification and never a "tested"/"untested" label.